A regulatory writer keeps receiving protocol drafts from colleagues in whatever layout each one prefers, and she loses days rearranging them into the formal structure expected for IND and IDE protocols. She wants a first draft that arrives in that structure already.

The Clinical Trial Protocol Draft Generation demo skill for Claude writes an initial full protocol that follows the formal FDA/NIH template for IND and IDE protocols. It builds that draft, for a phase 2 or phase 3 trial, from initial documentation about a new medical device or an investigational drug. To use it she uploads the ZIP file for `clinical-trial-protocol-skill` in Claude.ai or installs the skill in Claude Code. It is a sample skill: she should review the README.md file before use and edit the skill to match how she works.